**Step 0 of `aia-generation`**

Step 0 of the `aia-generation` skill, in Anthropic's ai-governance-legal plugin, asks whether an AI impact assessment is needed. It checks the house trigger criteria in the team's practice profile and, regardless of those, five further points. These are whether the AI makes or materially influences a decision affecting a person (employment, credit, access, pricing, content moderation), processes personal data about individuals, is customer-facing rather than purely internal, uses a third-party model where the company is the deployer, or falls in the elevated or high governance tier.